# The Full Deployment Sequence of the riv2025 Coding Agent Demo, in Order

Deploying `riv2025-long-horizon-coding-agent-demo`, Anthropic's archived and unmaintained AWS re:Invent 2025 demo, takes five stages, two of which are conditional.

**Stage 1: infrastructure, if stack resources changed.** `make deploy-infra` deploys the CDK (AWS Cloud Development Kit) stack. The stack accepts context variables, passed as `--context key=value` when deploying infrastructure. Among them, `projectName` defaults to `claude-code` and prefixes every AWS resource name. The `environment` variable defaults to `reinvent` and is a suffix that affects secret paths and the stack name. CloudWatch log retention comes from `logRetentionDays`, whose default is `7`.

**Stage 2: the Docker image.** The output of `make show-config` includes `ECR_URI`, the address of the ECR container registry. With that value, the operator logs in, builds for `linux/arm64` and pushes:

```bash
make show-config
aws ecr get-login-password --region us-east-1 --profile default | \
  docker login --username AWS --password-stdin <ECR_URI>
docker build --platform linux/arm64 -t <ECR_URI>:latest .
docker push <ECR_URI>:latest
```

**Stage 3: runtime environment, optionally.** If runtime environment variables changed, this command applies them:

```bash
make update-runtime-env
```

**Stage 4: a clean slate.** `make reset` clears agent state so that the next run starts fresh.

**Stage 5: a session.** `make launch` starts a new session. The alternative is to let the issue-poller workflow, which finds approved GitHub issues, trigger one.